A logistics team moves its Ruby shift-scheduling assistant from Claude Opus 5 to Claude Opus 5.6 by changing only the model name. The developer never set anything about reasoning depth, and he wonders whether the requests still run at the same level.

They do not. Depth of thinking on Claude Opus 5.6, Claude Sonnet 5.6 and Claude Opus 5.5 is controlled by `output_config.effort`, and those three models default to `medium`. Claude Opus 5 defaults to `high`. To request the earlier level, he states it explicitly through the Anthropic Ruby SDK:

```ruby
message = client.messages.create(
  model: :"claude-opus-5-6",
  max_tokens: 16000,
  output_config: { effort: "high" },
  messages: [{ role: "user", content: "Cover Friday's night shift fairly." }]
)
```

A thinking budget is no alternative, since these three models answer one with a 400.